Sorting stored Security posture snapshots from Claude Platform's Compliance API by date calls for real time values. One timestamp may have no fraction of a second while the next has six fractional digits, which is why string comparison is the wrong tool. Detecting missing data follows a different rule. The endpoint does not drop empty fields from its JSON, so the check is on the value, and the marker to look for is `null`.